An organization with a Priority Tier commitment that wants quicker token output from Claude Opus 5.5 should know about a restriction before planning around it: the faster inference configuration is not offered with that commitment. The same holds for jobs sent through the Batch API. Both exclusions apply to fast mode, the premium-priced Claude option enabled by `speed: "fast"`.